**Q: I'm pretty new to single-cell work in Python. What do I need to import for MultiVI, and how should my RNA and ATAC data be packaged?**

The MultiVI workflow in the scvi-tools skill of Anthropic's bio-research plugin imports four packages: `scvi`, `scanpy` as `sc`, `mudata` as `md` and `numpy` as `np`. Its recommended input format is MuData, a single object that holds both modalities. You read it from an `.h5mu` file with `md.read`. Inside it, `mdata.mod['rna']` is an AnnData object of RNA counts, and `mdata.mod['atac']` is an AnnData object of ATAC counts.

```python
import scvi
import scanpy as sc
import mudata as md
import numpy as np

mdata = md.read("multiome.h5mu")

print(f"RNA: {mdata.mod['rna'].shape}")
print(f"ATAC: {mdata.mod['atac'].shape}")
```